An IT administrator at a logistics company is asked every week how individual employees use Claude, and so far she has answered by emailing team leads and pasting their guesses into a spreadsheet. The List User Activity endpoint of the Claude API gives her measured numbers instead. A call to `GET /v1/organizations/analytics/users` returns activity metrics for each user in the organization, sorted by email address.

Two conditions apply. The organization must be on a Claude Enterprise plan, and the API key must carry the `read:analytics` scope. The key is sent as a bearer token, alongside the `anthropic-version` header:

```bash
curl https://api.anthropic.com/v1/organizations/analytics/users \
    -H 'anthropic-version: 2026-10-21' \
    -H "Authorization: Bearer $ANTHROPIC_API_KEY"
```

She should expect data to arrive with a lag of typically one day.